An MCP App is an interactive HTML interface that a Model Context Protocol (MCP) server returns for the host to render in the chat, and viewing rich media is one of the cases it fits. When a user asks to review a PDF, see a 3D model or preview generated images, text descriptions fall short. The MCP App embeds the actual viewer directly in the conversation, with pan, zoom and rotate.